Where a Claude model runs and where data sits at rest are separate questions on Claude Platform, and each has its own control. The location of stored data, along with endpoint work such as code execution and image transcoding, follows the workspace geo, which is configured for the workspace in the Claude Console. The location of model inference follows the inference geo, supplied in a request's `inference_geo` parameter or taken from the workspace default. Together, these two independent controls make up the data residency feature.